A research assistant has a survey spreadsheet on her laptop and wants an agent session to have it. Her draft script puts the local file name into the request that attaches files to the session.

That draft needs one change. The Claude API's Add Session Resource endpoint, the beta Managed Agents call `POST /v1/sessions/{session_id}/resources`, identifies the file through the required body parameter `file_id`. That value is the ID of a previously uploaded file, a string of 1 to 128 characters. The order is therefore fixed: she uploads the spreadsheet first, keeps its ID, and then sends that ID to the session.

```json
{
  "file_id": "file_011CNha8iCJcU1wXNR6q4V8w",
  "type": "file"
}
```

The body above holds both required parameters, `file_id` and `type`. She replaces the sample ID with the ID of her own upload.